Signing in to other apps with Claude, a beta feature, creates links that outlast a user's membership in an organization. Removing a user from a Claude Team or Enterprise organization doesn't unlink the apps they signed in to with their Claude account, and it doesn't close their accounts with those apps. Remove the user from each app as part of off-boarding.